# Side by side: `--profile` and `ANTHROPIC_PROFILE` in the `ant` CLI

Both the flag and the environment variable name a profile, a stored set of settings and tokens, for the Anthropic CLI to use. From `ant` 2.17.0 they differ in how they treat three other variables.

| Variable also set | With `ANTHROPIC_PROFILE` | With `--profile <name>` (2.17.0 or later) |
|---|---|---|
| `ANTHROPIC_API_KEY` | Wins | Ignored |
| `ANTHROPIC_AUTH_TOKEN` | Wins | Ignored |
| `ANTHROPIC_BASE_URL` | Wins | Ignored |

**The ordinary order.** `ant` takes the first credential that matches. An API key is checked first, supplied by `ANTHROPIC_API_KEY` or `--api-key-stdin`. An auth token is checked second, supplied by `ANTHROPIC_AUTH_TOKEN` or `--auth-token-stdin`. A named profile comes third, which is why exporting `ANTHROPIC_PROFILE` cannot displace a key or token already in the shell.

**The host.** Requests can be redirected with `ANTHROPIC_BASE_URL` or the `--base-url` flag. The variable keeps applying under `ANTHROPIC_PROFILE`, and it stops applying once a request on 2.17.0 or later carries `--profile`.

**Strictness.** The flag demands a usable profile. If the named profile does not exist, or exists but is not logged in, the request fails, even when an API key is exported. The request is spared only when `--api-key-stdin` or `--auth-token-stdin` passes a credential.

**One command is exempt.** `ant beta:worker` ignores `--profile`, so the right-hand column does not describe it.

**Choosing.** Reach for the flag when a request must use the profile no matter what the shell exports:

```sh
ant models list --profile staging
```

Use the variable when an exported key, token or host should be allowed to take precedence.